The engineering manager at a small game studio, Nadia, worries that one stubborn framework upgrade from a bot could soak up money over repeated repair attempts. She also wants more room than usual for a repository with difficult builds.

PR Steward, the Claude feature that pushes fixes to pull requests, gives each pull request from a listed bot its own spending limit, which covers all of its sessions on that pull request. The limit is $10 unless she sets `max_usd_per_pr`, a number from 5 to 50, under `steward:` in `.claude/skills/steward/SKILL.md`:

```yaml
steward:
  bot_authors: ["bot:renovate"]
  max_usd_per_pr: 25
```

A change can take up to five minutes to apply, and it reaches a pull request the next time PR Steward starts on it. Spend can pass the limit before PR Steward stops.